# Design note: layering `PreToolUse` hooks in a TypeScript Claude Agent SDK app

Our agent uses file tools and tools from MCP servers. We want three behaviors before a tool call: a security check on file changes, an audit record of MCP calls, and a general log. In the Claude Agent SDK these are hooks (callbacks) on the `PreToolUse` event, and each entry may carry a matcher that is tested against the tool name.

**Decision.** We register three entries of different scope under the one event. `fileSecurityHook`, `mcpAuditHook` and `globalLogger` are callbacks that we define.

```typescript
const options = {
  hooks: {
    PreToolUse: [
      { matcher: "Write|Edit|NotebookEdit", hooks: [fileSecurityHook] },
      { matcher: "^mcp__", hooks: [mcpAuditHook] },
      { hooks: [globalLogger] }
    ]
  }
};
```

**Why a regex for MCP.** A matcher may be a regular expression, and `^mcp__` triggers `mcpAuditHook` for any MCP tool whose name begins with `mcp__`. We do not have to list those tools one by one.

**Alternative considered.** Several independent checks can also be listed as separate entries with no matcher at all:

```typescript
const options = {
  hooks: {
    PreToolUse: [
      { hooks: [authorizationCheck] },
      { hooks: [inputValidator] },
      { hooks: [auditLogger] }
    ]
  }
};
```

Python expresses that layout with three `HookMatcher(hooks=[...])` entries passed to `ClaudeAgentOptions`. We chose scoped matchers because two of our callbacks concern only some tools.

**Constraint on implementation.** An MCP call matches both `mcpAuditHook` and `globalLogger`. Matching hooks run in parallel and can finish in any order, so neither callback may rely on the other having completed. Each one is written to work on its own input alone.